**What a one-entry list leaves out**

Listing only a new server's range on the proxy of a Claude Enterprise MCP tunnel drops the default allowance, which is the RFC 1918 private ranges. Servers that relied on that default are then outside the list. A correct edit contains two kinds of entries: the tightest range covering the out-of-range server, and every range where your remaining servers sit. The setting that behaves this way, as a replacement and not an addition, is `upstream.allowed_ips`.